`external_user_details` values can be replaced but never cleared once they are set on a Claude API user profile, the record for one end customer. This applies across the object's fields, such as `entity_type`, `country`, `onboarded_at`, and `account_status`. The fields are optional, so when you don't know a value, leave it out of the request. Don't send a placeholder, because you won't be able to empty the field afterward.